**Pauses that appear only next to server tool activity**

If tokens for continuing a turn show up only right after a server tool call or its result, and never in the middle of long prose, look at which model is serving the request. This pattern matches models earlier than those that support Resumable Messages, the Claude API beta enabled by `"resumption": {"type": "enabled"}` and the `resumption-2026-10-08` header. Those earlier models take the request without refusing it, yet those two points are their only pause points. Claude Opus 4.8 and Claude 5 and later models are the supported ones.